The supervisor of a Claude Code self-hosted runner, such as Kubernetes, Docker, systemd or a shell loop, has three jobs. It restarts the runner whenever it exits, waits longer between restarts when the runner keeps exiting right after it starts, and tells someone when that keeps happening. In production, it should restart the runner on a fresh disk, in a new container or VM. On-demand runners are the exception and aren't restarted, since their work order is single-use. Self-hosted environments are in public beta on Team and Enterprise plans.